**Worked example: flagging variances with the portfolio-monitoring skill**

This example applies the rules of the portfolio-monitoring skill, from Anthropic's anthropics/financial-services repository, to an imaginary company. All figures are hypothetical.

The skill sorts results into three colours. Green means within 5% of plan. Yellow means 5-15% below plan and is flagged for discussion. Red means more than 15% below plan, or a risk of covenant breach, and needs immediate attention.

Suppose quarterly revenue is $48 million against a budget of $50 million. The skill tracks revenue versus budget in both dollars and percent, so the shortfall is $2 million, or 4%, which is Green. EBITDA (earnings before interest, taxes, depreciation and amortization) of $9 million against a budgeted $10 million is 10% short and earns Yellow. Had EBITDA come in at $8 million, the 20% gap would be Red.

Leverage is computed as Net Debt / LTM EBITDA, where LTM means last twelve months. Net debt of $120 million over LTM EBITDA of $40 million gives a ratio of 3.0. The remaining financial indicators on the skill's list, which is adapted to the company's sector, are EBITDA margin versus budget, cash balance and net debt, interest coverage ratio, capex versus budget and free cash flow.

These results feed a five-part summary. A one-paragraph executive summary states whether the company is tracking ahead of, behind or on plan. A table of key performance indicators shows actual, budget and prior period. The Yellow EBITDA result appears among the red and yellow flags, with context. Covenant compliance status follows if applicable, and questions for management come last.